**No "Group and sort" icon in my sidebar**

*A coworker told me to hover over a heading and click "Group and sort" in Claude Desktop's Code tab. All I have is an icon called Filter that's always visible. Am I missing something?*

You're on the earlier layout of the Code tab, and your coworker described the current one. In the earlier layout, the **Filter** icon in the sidebar's session list shows without any hovering. Click it and use **Group by** or **Sort by** to arrange your sessions. Archived sessions are reached from the same icon: select **Status**, then **Archived**, and they show in the list.